**Worked audit: sorting a feature inventory in a HIPAA-ready organization**

An organization with HIPAA readiness enabled on the Claude API lists the features in its codebase and decides which ones protected health information (PHI) must avoid. Anthropic's eligibility tables, grouped like the Features overview, rate features "Yes", "Yes (qualified)" or "No" for Legacy zero data retention (ZDR), Enterprise Frontier Safeguards ZDR (in beta) and HIPAA readiness. This audit reads the HIPAA rating and shows the ZDR rating for contrast.

| Feature | ZDR | HIPAA | Result |
| :-- | :-- | :-- | :-- |
| Citations (Messages API) | Yes | Yes | Confirm against the BAA and guide |
| Effort (Messages API) | Yes | Yes | Confirm against the BAA and guide |
| Web fetch tool | Yes | No | No PHI |
| Browser use tool | Yes | No | No PHI |
| Files API | No | No | No PHI |

A "No" for HIPAA ends the question whatever the API does with the request. Some ineligible features produce a `400` error, while requests that include the browser use tool are not blocked, and the prohibition is identical in both situations.

Web fetch is the row most easily misread. Its ZDR rating is "Yes" and a ZDR arrangement lets it run, yet the HIPAA Implementation Guide lists it as not covered.

The inventory also includes one service built on Claude Managed Agents. It gets no PHI, because no Managed Agents feature is eligible for HIPAA readiness. Self-hosting wouldn't change this, since that exception concerns Legacy ZDR only.

The two "Yes" rows still go through a last check against the signed Business Associate Agreement (BAA), which is the official record of covered features, and the guide.